bid-strategy-diagnostics belongs to OpenAI Ads Optimizer by Automations.app, a Claude marketplace plugin for ChatGPT Ads. The skill assesses delivery warnings and bid warnings. It bases the assessment on confirmed campaign settings and does not guess at how the algorithm behaves. Like the rest of the plugin, it is educational and not endorsed by OpenAI.